**Q: Our CI bot has a service account key. Can it call the Claude Rate Limits API, or must we mint something else?**

It can, provided the key is scoped to the organization. The Rate Limits API endpoints are part of the Admin API, which accepts these credentials:

- a Console Admin API key
- an access token with the `org:admin` scope
- a personal or service account key scoped to the organization

A personal or service account key carries the permissions of its user or service account and nothing more, so check what your bot's service account is permitted to do. If the bot's key is scoped to a single workspace, it won't work, and the same goes for workspace keys. In that case, switch to one of the three credential types above.